**Can I fill in two variants of a union param at once and let the Anthropic Go SDK send both?**

No. The SDK models a request union as a struct with one field per variant, each name prefixed with `Of`, and only one of those fields can be non-zero. That non-zero field is what gets serialized. An illustrative union of a cat or a dog looks like this:

```go
type AnimalUnionParam struct {
	OfCat *Cat `json:",omitzero,inline"`
	OfDog *Dog `json:",omitzero,inline"`
}

animal := AnimalUnionParam{
	OfCat: &Cat{Name: "Whiskers"},
}
```

Here the cat is serialized and `OfDog` stays at its zero value. When your code needs to know whether a particular variant field is set, check it with `param.IsOmitted()`.